**Briefing for maintainers: notes and habits for a Claude Code slash command**

*Subject.* The command-development skill in the plugin-dev plugin (anthropics/claude-plugins-official) offers a MAINTENANCE NOTES template, an HTML comment for whoever looks after a slash command.

*What the template holds.* CODE STRUCTURE maps ranges of lines to what they do. DEPENDENCIES lists needed tools, and the sample names git 2.x or later, jq and bash 4.0+. PERFORMANCE, SECURITY CONSIDERATIONS and TESTING come next. FUTURE IMPROVEMENTS collects TODO items, and RELATED FILES points to shared files such as `lib/parser.sh`.

*Security.* The sample records three practices, one of which relies on allowed-tools, the frontmatter field that restricts the tools available to a command:

```
SECURITY CONSIDERATIONS:
  - Validates all inputs to prevent injection
  - Uses allowed-tools to limit Bash access
  - No credentials in command file
```

*Principles for the writing.* Among the skill's five documentation principles, the first tells authors to write for their future self and assume they will forget details. The other four are to put examples before explanations, to use progressive disclosure (basic information first, with details available), to keep docs current by updating them when code changes, and to test docs by confirming that the examples actually work.

*Upkeep over time.* Five maintenance habits are recommended. Version everything, so there is a record of what changed and when. Deprecate gracefully, warning users before a feature is removed. Write migration guides to help users upgrade. Archive old docs so that previous versions remain accessible. Review the documentation regularly to ensure that it matches reality.